**False positives? Every security scanner I've used buried us in noise.**

Claude Security addresses that with a validation step applied to all findings. Every finding passes through multi-stage verification, during which Claude critically reviews its own results before they are surfaced to you. The outcome is fewer false positives and less noise. Fewer does not mean none: if a finding turns out to be wrong, it can be resolved as Dismissed, with false positive as the reason. Each finding also carries a "Why Claude believes it" field covering the exploit scenario, its preconditions and the impact, which helps you judge it. Claude Security is in beta for users on Enterprise plans.